Before writing any real code, a backend developer at a bicycle repair booking service wants one terminal command that proves the team can see when Anthropic staff opened its content. Access Transparency, which eligible customers receive, delivers those human views as `anthropic_access` activities on the Compliance API Activity Feed. This curl call asks for up to 50 of them:

```bash
curl --fail-with-body -sS -G \
  "https://api.anthropic.com/v1/compliance/activities" \
  --data-urlencode "activity_types[]=anthropic_access" \
  --data-urlencode "limit=50" \
  -H "x-api-key: $ANTHROPIC_COMPLIANCE_ACCESS_KEY" \
  -H "anthropic-version: 2026-10-21"
```

The `-G` flag, paired with `--data-urlencode`, builds the query: the activity type filter and `limit=50`. Authentication uses a Compliance Access Key, passed in the `x-api-key` header from the environment variable. The `anthropic-version` header is set to `2026-10-21`. The Compliance API must be on for the feed to be readable.